The OpenReplay plugin for Claude lets users query their OpenReplay data in natural language, meaning requests written in ordinary words. According to its Claude Marketplace listing, those abilities include searching user sessions and replaying them. The listing puts it this way: "Query your OpenReplay data using natural language."